# Code Review: Client Setup for a Claude Skills Notebook in Python

A teammate submitted this setup cell, modeled on the Claude Cookbook Skills notebook of October 14, 2025.

```python
import os
from anthropic import Anthropic
from dotenv import load_dotenv

load_dotenv(".env")
API_KEY = os.getenv("ANTHROPIC_API_KEY")
MODEL = os.getenv("ANTHROPIC_MODEL", "claude-sonnet-4-6")
client = Anthropic(api_key=API_KEY)

test_response = client.messages.create(
    model=MODEL,
    max_tokens=100,
    messages=[{"role": "user", "content": "Say 'Connection successful!' if you can read this."}],
)
print(test_response.content[0].text)
```

**Configuration: approved.** Loading `.env` through `load_dotenv` and reading both variables with `os.getenv` matches the notebook, including the `claude-sonnet-4-6` default for `ANTHROPIC_MODEL`. Please also raise a `ValueError` when `API_KEY` is empty, as the notebook does.

**No beta headers on the client: correct.** `Anthropic(api_key=API_KEY)` is the whole constructor call. The beta headers for Skills get added per request, on the calls that use Skills.

**Connection test: small addition requested.** Printing `content[0].text` shows the reply. The notebook's test also reports token usage, so add:

```python
print(test_response.usage.input_tokens, test_response.usage.output_tokens)
```

**Note for the follow-up change.** This call checks only the API connection and involves no Skill (a package of instructions, code and resources that Claude loads for a task). Skills require the code execution tool to be enabled, so the first request that uses one must include that tool. In the notebook, such requests go through the beta method `client.beta.messages.create()` and pass their beta flags in the `betas` parameter.